Up to 500 km is the configurable radius within which the Amadeus Travel Builder APIs find airports around a latitude/longitude point, with ranking by relevance. An application that starts from a coordinate and needs a list of airports can have this code written with a component of Amadeus's Claude plugin, Amadeus Travel Builder. The component's name is `nearest-airports`.